**Q: I want both a ranked list of who owes the most and the true amount outstanding from QuickBooks. How are the skills in Anthropic's Small Business plugin supposed to get both?**

With two calls. The plugin's QuickBooks report traps file says a constrained aging call (one limited with something like `top_n`) answers "who are the biggest offenders," never "what is the total," because its summary covers only the returned rows. So a skill that needs both makes:

1. A constrained call for the names and the ranking.
2. A separate call for the total, using the balance-sheet A/R (accounts receivable) or A/P (accounts payable) line.

According to the file, that balance-sheet line is always the whole book and always small.